# The Microsoft Foundry keys in Claude Desktop on 3P

Claude Desktop on 3P is Claude Desktop configured to use a third-party inference provider. To make Microsoft Foundry that provider, an administrator sets `inferenceProvider` to `foundry`, names the Foundry resource, lists the models and provides exactly one credential source.

**The resource.** `inferenceFoundryResource` is a string, available since version 1.2581.0 and labeled **Azure AI Foundry resource name** in the in-app configuration window. The app builds the endpoint URL from it. The key stays mandatory when `inferenceFoundryBaseUrl` sends traffic through a gateway, and in that case it should name the resource behind the gateway.

**The models.** `inferenceModels` must also be set, and its entries are Microsoft Foundry deployment names.

**An API key as the credential.** `inferenceFoundryApiKey`, a string that also dates from version 1.2581.0, holds the API key for Microsoft Foundry inference. Its label is **Azure AI Foundry API key**. The key is shared, so it gives no per-user identity.

**Entra ID sign-in as the credential.** Two strings, both available since version 1.9255.0, identify an app registration in Microsoft Entra ID:

- `inferenceFoundryTenantId` is the Directory (tenant) ID of the registration that has the Cognitive Services scope.
- `inferenceFoundryClientId` is the Application (client) ID of that registration.

A third key, `inferenceFoundryAuthFlow`, controls how the sign-in runs. It is an enum, available since version 1.19367.0 and labeled **Entra ID sign-in flow**. It accepts `device-code`, which is the default, `browser` for the system browser, and `broker` for the operating system's identity broker.